**How can I tell which secret store the MCP Inspector is actually using right now?**

Check stderr or the web client.

On stderr, when the store is selected, the MCP Inspector prints a warning for any fallback from the keychain. A second warning appears if the secrets file is unencrypted, loosely permissioned or unreadable. The web client's startup banner also includes a `Secrets:` line on every run.

In the web client itself, a footer names the active store in the **Client Settings**, **Server Settings** and **Add / Edit / Clone server** dialogs. That footer changes into a warning when the store is memory-only, unencrypted, loosely permissioned or unreadable.